**Q: What do I install and import to run the Cookbook's cache-warming demo in Python? I normally make plain blocking calls.**

The Claude Cookbook's speculative prompt caching example (May 15, 2025), which warms the prompt cache while a user types, is written asynchronously. It installs two packages in a notebook, `anthropic` and `httpx`, and you may need to restart the kernel to use updated packages.

```python
%pip install anthropic httpx --quiet
```

```python
import asyncio
import copy
import datetime
import time
import httpx
from anthropic import AsyncAnthropic

MODEL = "claude-sonnet-5-5"
client = AsyncAnthropic()
```

`AsyncAnthropic` is the asynchronous client of the Anthropic Python SDK, and `asyncio` runs the warming request as a background task. `httpx` downloads the SQLite files that serve as context. The model is set to `claude-sonnet-5-5`.